Lucía merged two departments' plugin catalogs into one file. Both lists had an entry called `deploy`, and one entry reached its folder through a path that climbs out with `..`. She wants to know whether the merged file is safe to publish.

It isn't yet, and `claude plugin validate .` in Claude Code will say so when run from the marketplace directory. Both problems are errors:

- `Duplicate plugin name "<name>" found in marketplace` appears when two entries share a name. Every plugin needs a unique `name`, so one `deploy` must be renamed.
- `Path contains "..": <path>` appears under `plugins[N].source` when a source path has `..` segments. She should write the path relative to the marketplace root with no `..`, in the style of `./plugins/my-plugin`.

After both edits, a second run confirms the errors have cleared.